**Code review: an overly broad Workload Identity Federation rule for Kubernetes**

A pull request adds a federation rule so that pods in a self-managed Kubernetes cluster can call the Claude API through Workload Identity Federation (WIF). A federation rule's `match` block decides which cluster-signed service account tokens can be exchanged for an Anthropic access token. The proposed block reads:

```json
"match": {
  "subject_prefix": "system:serviceaccount:*"
}
```

**Comment 1: the subject covers the whole cluster.** Kubernetes tokens carry a `sub` claim shaped like `system:serviceaccount:<namespace>:<service-account>`, and the trailing `*` makes this a prefix match. Every service account in the cluster satisfies it, which means any pod could get a federated Anthropic token. Please write out the namespace and the service account name in full and drop the `*`.

**Comment 2: `audience` is missing.** Every pod already has a default-audience token projected into it. A rule with no `audience` matcher accepts those tokens too. Require an audience here, and put the identical value on the pod's `serviceAccountToken` projection, so that Anthropic turns default-audience tokens away.

**Suggested change**, for the `inference-worker` service account in the `inference` namespace:

```json
"match": {
  "subject_prefix": "system:serviceaccount:inference:inference-worker",
  "audience": "https://api.anthropic.com"
}
```

The matching projection in the pod spec:

```yaml
- serviceAccountToken:
    audience: https://api.anthropic.com
    expirationSeconds: 600
    path: token
```

**Comment 3: the description says another namespace will need access later.** Please don't loosen this rule to fit it. When that namespace is ready, give it a separate federation rule and a separate Anthropic service account.